Aiko handles administration for a furniture importer, and the tax number stored on the company's Claude Team plan is out of date. She has looked for a separate tax page and found nothing, so she asks where the number is edited.

On a Claude Team plan, the Tax or VAT ID is added or changed through the payment method form:

1. Go to Billing Settings.
2. Click the "Update" button next to the payment method.
3. In the payment update form, find the field for the Tax or VAT ID.
4. Enter the ID or modify the existing one.
5. Save the changes.

The same steps work for adding an ID that was never entered at signup. Aiko's corrected number will apply to future billing cycles, and invoices that were previously completed will not be revised.